Usage charts at a marathon-training planner show plenty of runners who logged in to the site with their Claude account but never connected the planner inside Claude. The developer had assumed that one step covered both.

It doesn't. Signing in with Claude, a beta service on Claude Platform, gets a person into your product and does not add your connector to Claude. The person still has to add it, and your site can send them to the right place. Put a button labeled **Connect to Claude** on the page that follows sign-in, and point it at your listing's URL in the Connectors Directory:

```text
https://claude.ai/directory/connectors/SLUG
```

`SLUG` stands for your listing's slug, so the planner's developer swaps in the slug of the planner's own listing. Endpoints, parameters and behavior can change during the beta.